Building a retro-styled scoreboard for his team's test results, Kenji wants a frame in the Claude Code terminal with doubled lines across the top and bottom and thin lines down the sides. His first attempt came out the opposite way.

Kenji's scoreboard is a `Box` element in a Claude Code mod, a plugin that draws by returning elements from a `ui.render` hook. Two `borderStyle` names mix line weights, and they're easy to swap. In the terminal, `'singleDouble'` draws thin lines on the top and bottom with double lines on the sides, giving the top edge `╓──╖`. The name `'doubleSingle'` draws double lines on the top and bottom with thin lines on the sides, giving `╒══╕`.

The first word describes the top and bottom, and the second describes the sides. Kenji needs:

```js
borderStyle: 'doubleSingle'
```